# Decision guide: wait or change course on the Claude API beta

When work on the Claude API beta does not move forward, time resolves some cases and others need a different resource. This guide sorts four situations.

**You received `gcp_project_controlled_by_another_organization` (HTTP 409).** Another organization has data controls turned on for this Google Cloud project, or it turned them off recently. Read the error message, because it says how long to wait. The accompanying details object is `BetaGCPProjectControlledByAnotherOrganizationErrorDetails`.

**You received `storage_in_use` (HTTP 409).** The bucket is already in use, or it was in use recently. Here the documented remedy is a change: name a different bucket. The details object is `BetaStorageInUseErrorDetails`.

**A Message Batch has not finished.** A Message Batch is a batch of Message creation requests. Keep checking it with `GET /v1/messages/batches/{message_batch_id}`, which is idempotent and can be used to poll for completion. To access the results, make a request to the `results_url` field in the response.

**The environment you want was archived.** An environment archived through `POST /v1/environments/{environment_id}/archive` cannot be used to create new sessions, so a new session needs an environment that is not archived. Archiving is distinct from `DELETE /v1/environments/{environment_id}`, which deletes the environment by ID and returns a confirmation of the deletion.

Since the two errors share status 409, the `error_code` value is what tells them apart.